**Code review: a web-research subagent for a Claude Managed Agents team (Python, beta)**

The code below creates the researcher for a sales-proposal team, following the Claude Cookbook multiagent recipe of May 3, 2026. In that design a coordinator agent hands work to specialist subagents and writes the proposal from their reports.

```python
import anthropic

client = anthropic.Anthropic()
BETAS = ["managed-agents-2026-04-01"]

agent = client.beta.agents.create(
    name="prospect_researcher",
    description="Researches what companies in a given industry segment and size tier typically prioritize.",
    model="claude-opus-5",
    system="""Given a prospect's industry and size, use web search to find:
- What companies in that segment typically list as strategic priorities
- Recent trends or pressures in that industry
- Common operational pain points at that scale
Return via send_to_parent: {"priorities": [...], "recent_moves": [...], "pain_points": [...], "sources": [...]}""",
    tools=[
        {
            "type": "agent_toolset_20260401",
            "configs": [{"name": "web_search"}, {"name": "web_fetch"}],
        }
    ],
    betas=BETAS,
)
prospect_researcher = agent.id
```

**Creation call.** All six arguments match the recipe's pattern, and the last line saves the new agent's `id`, which is the value the recipe keeps for each specialist.

**Role definition.** The recipe gives every subagent three things of its own: a system prompt, an output shape, and only the tools its job requires. This agent has all three, and none of them mention pricing or case studies.

**Tools.** The `configs` list names `web_search` and `web_fetch`, which is how the recipe equips its researcher. A reviewer should expect a different form on the file-reading teammates: the case-study picker and pricing modeler pass `[{"type": "agent_toolset_20260401"}]` and omit `configs`.

**Reporting.** The final line of the prompt tells the agent to answer through `send_to_parent`, the route by which a specialist reports to the coordinator, and it fixes four JSON keys. The case-study picker does the same with its own shape, `{"picks": [{"file": ..., "customer": ..., "why_relevant": ...}, ...]}`.